# Troubleshooting entry: "Authentication failed" from the Claude API token exchange

**Symptom.** A workload using Workload Identity Federation (WIF), which trades a JWT from your identity provider for a short-lived Anthropic token, calls `POST /v1/oauth/token` and receives a `401` `authentication_error` with the message `Authentication failed`.

**Why the response says so little.** The error is opaque on purpose, and the message never changes. Anthropic writes the deny reason to the authentication history and leaves it out of the response body.

**First step.** Open the authentication history page in the Claude Console at https://platform.claude.com/keys/workload-identity?tab=history. For recent attempts it lists the issuer and federation rule that Anthropic evaluated, the JWT claims that it inspected, and the validation step that failed. This is usually enough to skip manual inspection of the token.

**If the reason is `jti_reused`.** The JWT that you send is called the assertion. When an assertion carries a `jti` claim, it is good for a single exchange. A retry loop that resends it, or a refresh that rereads a token that has not rotated, is denied on the second attempt. Mint a new assertion for every exchange.

**If you must work from the token.** Decode the payload of the assertion that you sent:

```bash
jq -rR 'split(".")[1] | gsub("-";"+") | gsub("_";"/") | @base64d | fromjson' <<< "$JWT"
```

Then compare it with your issuer and rule configuration in this order:

1. `iss`
2. `aud`
3. `sub` and each entry of the rule's `claims`
4. `exp`, `nbf` and `iat`
5. Reachability of the JWKS, the issuer's set of public signing keys